Context window size for a Claude Code subagent that isn't a fork comes from the subagent's own model, not from the parent conversation's model. A subagent is an assistant that handles a delegated task in a context window separate from the main one. If you delegate to a model with a smaller window, that subagent gets the smaller window.